**Q: So screenshot pruning and summarization aren't an either/or choice for a Claude computer use agent? I'm thinking prune routinely and summarize only now and then.**

That matches Anthropic's advice. Its May 2026 article on computer and browser use calls the two techniques complementary. The cache-aware rolling buffer, which replaces older screenshots with placeholders in batches, works turn to turn to keep token growth manageable. Compaction, which summarizes the conversation before discarding it, runs occasionally to reclaim the rest of the context window without losing earlier context. Keep compaction rare rather than running it every few turns, because each compaction event invalidates the prompt cache by design.